**Q: First week writing Go, so apologies if this is obvious. What do I `go get`, and what function gives me a client, if our company reaches Claude through Claude Models on Google Cloud (Anthropic managed)?**

Fetch the `googlecloud` package from Anthropic's Go SDK module:

```bash
go get github.com/anthropics/anthropic-sdk-go/v2/googlecloud
```

Note the `v2` segment in the path. Once the package is in your module, you create the client by calling `googlecloud.NewClient()`. That client resolves your Google credentials and builds the base URL from your project, location, and workspace ID, so you don't construct the URL by hand. The Go client, like the SDK client for Claude Models on Google Cloud (Anthropic managed) in every other language, is in beta.